**Our escalation threshold changed last week. What are my options for updating the corporate-legal plugin without starting setup over?**

The closing note of the cold-start-interview skill, the setup interview in the corporate-legal plugin of Anthropic's claude-for-legal repository, gives three ways to change the practice profile, which is the config file recording your house positions. You can say it in plain words, such as "update my playbook to prefer X" or "change my escalation threshold to Y", and the relevant skill will write the change. You can also re-interview just one part:

```
/corporate-legal:cold-start-interview --redo <section>
```

The third route is to open the config file and edit it directly.